A construction management app lets an agent order materials, and the team wants each order to show which site manager was behind the conversation. Their workaround is asking the agent to type the manager's name into a notes argument.

Self-hosted Claude Managed Agents offers something firmer when single sign-on is in use. The agent identity token, a short-lived JWT the server signs for an MCP tool call, can also name the caller that created the session. The ordering MCP server reads that from the `actor_sub` and `actor_iss` claims.

The label matters. `actor_sub` doesn't mean that this person approved the call, because the model chooses each call. "Session started by" is accurate on the order record, and "approved by" is not. The claim can also be missing, for example on a subagent's call or in a session created with the server API key.